A business that has not connected Gusto sees no Payroll section at all in the report from Anthropic's business-pulse skill, and one without DocuSign sees no Signatures section. The same holds for Shopify's Commerce section, Square's Fulfillment section, TikTok Ads' Ads section, Card spend from Ramp / Expensify, RingEx Chat signals and Zoho Desk's Customer Support section. This follows from a rule in the Small Business plugin's business-pulse skill: "include only if the connector is available; omit the section entirely if not."